**If I cap someone's spend in Claude Enterprise, can they get around it by using the Office add-ins or Claude Design?**

They can't. Claude for M365, meaning the Excel, PowerPoint, Word, and Outlook add-ins, falls under the same organization, group, and per-user spend limits as other surfaces. Your model restrictions apply there too.

Claude Design, currently in beta, bills from your organization's consumption at standard API rates, and org, group, and per-user limits all apply to it. A capped user working in Word or in Claude Design is therefore still bound by their limit. Both surfaces appear as separate products in Analytics, the spend export, and the Analytics API, so you can check their usage individually.